**Q: Each of our queue workers sits idle waiting for Claude Fable 5 to finish a coding job. Is there a better pattern?**

Yes: consider restructuring the harness (the code that launches and manages runs) so that it checks on runs asynchronously instead of blocking. Scheduled jobs are one way to do this. Start the run, release the worker, and let a scheduled job look in on it later.

The reason is turn length. At higher effort settings, a hard request to Claude Fable 5 can take many minutes, particularly when the task requires gathering context, building, and self-verifying. Autonomous runs can extend for hours. A coding job that reads the repository, writes the change, and then checks its own work combines all three of those activities.